**A recreated folder that Claude Code still treats as missing**

A folder can be deleted and rebuilt at an identical path while your shell stays attached to the old, deleted copy. In that state, `claude` fails even though the path looks valid. Refresh the shell's location by running `cd "$PWD"`, or step out of the folder and back in, and then start `claude` again. When the folder is simply gone, move to any existing location such as home or your project. Both steps resolve Claude Code's `The current directory no longer exists` error.